**Scope format for Microsoft Entra ID when the resource parameter is omitted**

**Scope** must be written in full when Claude Desktop omits the OAuth `resource` parameter for a managed MCP server that signs in through Microsoft Entra ID. The full form is the Application ID URI, a slash, and the scope name. The URI is shown under **Expose an API** on the app registration that represents the server's API:

```
api://<api-app-id>/<scope-name> offline_access
```

Entra ID reads a scope without this prefix as a Microsoft Graph scope, so the MCP server could end up receiving a token for Microsoft Graph.